**I'm looping over all our workspaces to audit their rate limits, but the default one never shows up. Where do the IDs come from, and why is it skipped?**

There are two places to get the IDs that `/v1/organizations/workspaces/{workspace_id}/rate_limits`, the workspace endpoint of Claude's Rate Limits API, needs. You can call the List Workspaces endpoint, or you can look under Workspaces in the Claude Console at `platform.claude.com/settings/workspaces`.

If your loop is built on List Workspaces, the omission is expected: that endpoint leaves out the default workspace unless the request includes `include_default=true`. Add that parameter to the List Workspaces call to get the default workspace in the results. It is separate from `include_inherited`, which belongs to the rate limits request and adds values inherited from the organization.